**Using an OAuth-protected MCP server from TypeScript**

To give an agent the tools of a Model Context Protocol (MCP) server that sits behind OAuth, finish the OAuth flow in your own application and keep the access token it produces. The TypeScript Claude Agent SDK then sends the token as a bearer `Authorization` value. The wildcard in `allowedTools` permits all tools from the server named `oauth-api`, and `accessToken` below is the token your code obtained. The place for the token is `headers`, inside the server's `mcpServers` entry.

```typescript
mcpServers: {
  "oauth-api": {
    type: "http",
    url: "https://api.example.com/mcp",
    headers: { Authorization: `Bearer ${accessToken}` }
  }
},
allowedTools: ["mcp__oauth-api__*"]
```